An append-only conversation is one where new turns are added to `messages` and earlier turns stay unchanged. Claude Haiku 5.5 requires this pattern whenever thinking blocks are sent back to the Claude API, because changing earlier turns invalidates those blocks. The rule is a breaking change from Claude Haiku 4.5, and it applies to code that returns thinking blocks in later requests.